**My manager mentioned "EFS" for our Claude usage on Agent Platform and I nodded along. What is it, and is it generally available?**

EFS stands for Enterprise Frontier Safeguards, and on Google Cloud's Agent Platform it is in beta. With EFS, encrypted copies of the prompts and responses that it covers are held in Cloud Storage buckets in your own Google Cloud project. Coverage extends only to the endpoints and models that the setup guide from your Anthropic account team lists, and it excludes batch prediction. One restriction to know from the start: do not use EFS for traffic that includes protected health information (PHI). That holds even for a customer that has a Business Associate Agreement (BAA) with its cloud provider.